**Fixing `Nothing was stashed` when teleporting in Claude Code**

The Claude Code error `Nothing was stashed: "f" is now a folder in place of a tracked file or link` has two remedies, both named in the message. You can commit the change, or you can move the folder somewhere else. After doing either one, run the teleport again. Teleporting here means pulling a cloud session into your terminal, for example with `claude --teleport` or `/teleport`, and the error shows up after you choose its stash option.